Priority Tier capacity commitments, which reserve input and output tokens per minute for prioritized Claude API requests, are no longer available for purchase. Existing commitments are still honored: an organization that holds one can continue using Priority Tier through the end date of its contract. Service tiers as a whole are legacy. Anyone who needs guaranteed capacity should contact Anthropic sales at https://claude.com/contact-sales.